**Q: I have a client ID, a client secret and an account ID for backend automation on my own Zoom account. What does the token call look like?**

That case is the S2S flow. The OAuth runbook in the partner-built Zoom plugin for Claude (anthropics/knowledge-work-plugins on GitHub) shows it as a POST to `https://zoom.us/oauth/token`. The `Authorization: Basic` header holds the client ID and client secret, joined by a colon and base64-encoded. The content type is `application/x-www-form-urlencoded`, and the body sets the grant type to `account_credentials` along with the account ID.

```bash
curl -X POST "https://zoom.us/oauth/token" \
  -H "Authorization: Basic $(printf '%s:%s' "$ZOOM_CLIENT_ID" "$ZOOM_CLIENT_SECRET" | base64)" \
  -H "Content-Type: application/x-www-form-urlencoded" \
  -d "grant_type=account_credentials&account_id=$ZOOM_ACCOUNT_ID"
```

A working request returns JSON with `access_token`.